Kenji writes firmware and has a homemade script that counts characters in his transcript file to guess how large a conversation has grown before he changes models.

He can drop that guess. In Claude Code v2.1.251 or later, a `PreModelSwitch` hook, which runs just before a requested model switch, receives a number called `context_tokens`. It is the count of tokens that the next request will re-send as its prompt. Claude Code computes it from the last response in the main conversation by adding four kinds of tokens: input, cache read, cache creation, and output.

A command hook gets its input on stdin, so Kenji can read the value with `jq`:

```bash
jq -r '.context_tokens'
```

His script should handle zero. If he switches before Claude has produced any response, `context_tokens` is `0`.